**Q: Can I push the "preinstalled SSH programs" setting at lunchtime? I figure it won't kick in until people restart Claude Desktop anyway.**

That assumption is risky. Claude Desktop can apply `sshHostProgramsPreinstalled` without a restart, and changing the key in either direction, on or off, interrupts running work. The key controls whether SSH remote sessions use the remote server and Claude Code that you preinstalled on the hosts or the copies in users' home directories.

Pick a time when no work runs on the SSH hosts, and count overnight runs as work: an evening push can still interrupt a job that someone left going. Tell users about the change before you deliver it.